`gcp_project_controlled_by_another_organization` is an HTTP 409 error code from the Claude API's beta Update Google-Managed Project Data Controls endpoint. It means that a different organization has data controls (encryption key or storage bucket settings) turned on for the Google Cloud project, or turned them off recently. The error message states how long to wait. Only one organization at a time can have controls turned on for a project, and an organization must have proved that it owns the project before it can update them.